A checkout whose remotes all lack a `gh` (GitHub CLI) sign-in on a GitHub host can keep Claude Code from starting a watch, meaning Claude's continued work on a pull request. What to do depends on the host. With GitHub Enterprise, sign in from the shell and repeat `/ship` or `/steward`:

```bash
gh auth login --hostname HOST
```

With any other host, look at the message and the lines printed above it for the fix, which might be to push the branch first. The wording you see is `I can't watch the branch with git alone` or `I can't watch this branch:`.